A surf forecast service texts one short line per beach each morning. Its developer estimates usage by counting the words in those lines, and the estimate lands far below the output tokens that the Claude API reports.

The gap comes from thinking, the reasoning that Claude does before it answers. Output tokens count the full thinking, while the response shows only a summary of it or nothing at all. Counting visible text therefore misses part of the total, even when a summary is displayed. Claude 5 and later models think by default, and thinking is billed as output.

The response already breaks the number down. Read `usage.output_tokens_details.thinking_tokens` to see the share of output tokens that went to thinking, and log that field for each forecast in place of the word count. If the forecasts need less reasoning, lower effort and compare the field before and after.